**`s3_uri` on an `s3_object` resource (Claude Managed Agents on Amazon Bedrock, beta)**

`s3_uri` names the S3 object to copy into the sandbox, as `s3://bucket/name` or `s3://bucket/folder/name`, with no trailing `/`. It can be up to 1024 bytes in total and 255 bytes in each name after the bucket. Each folder name must begin with an ASCII letter or digit and hold only ASCII letters, digits, `.`, `_` and `-`. The object's own name is accepted if it follows that rule. Other names can fail with a 400 error that a retry does not fix, so copy the object to a conforming name and send that one.